An app that began as a personal call viewer is being expanded to serve a whole company. Its maintainer plans to move from the single-user Zoom permission to the company-wide one and worries that some existing features will drop off the list of covered APIs.

The Classic OAuth Scopes reference in the Zoom plugin, found in Anthropic's knowledge-work-plugins repository, shows no such gap. It lists 30 APIs under the scope `phone:read` ("View your phone information"), and every one of the 30 appears again under `phone:read:admin` ("View all users' phone information"). Get user's call logs, Download a phone recording and Get a user's profile, for example, are in both lists. The admin scope then adds many account-level read APIs, among them Get account's call logs and List phone users. By these lists, each read API the app already calls is also associated with the admin scope.